**Q: Our Bedrock integration calls Claude with Converse. Can it use Resumable Messages as is?**

Not through Converse. On Amazon Bedrock (bedrock-runtime), Resumable Messages, the beta feature for resuming a paused Claude turn with another request, works through InvokeModel only. To use it on bedrock-runtime, send the turns you want to resume through InvokeModel.

Check where you deploy as well. Resumable Messages is not available in AWS GovCloud, and that exclusion applies to both Amazon Bedrock and Amazon Bedrock (bedrock-runtime). Moving from Converse to InvokeModel therefore solves the first restriction only. A GovCloud deployment cannot use the feature on either Bedrock offering.